**New to the Claude API here. Do responses carry any kind of tracking number, or only the failed ones?**

All of them do. The Claude API attaches a `request-id` header to every response, successful or not, and the value is unique to that call. It looks like `req_018EeWyXxfu5pfWkrYcMdjWG`.

When a call fails, you get the identifier in a second place: the error response body has a `request_id` field holding the same value as the header. Note the spelling difference, a hyphen in the header name and an underscore in the body field.

The ID matters most when you need help. If you contact support about one particular request, put its request ID in the message, because that helps get the issue resolved quickly.